`tinyphone-guided-access` is a skill in the Tinyphone plugin for Claude that deals with Guided Access on iPhone and iPad when the feature fails. One topic is why Guided Access will not start, where the marketplace listing mentions being outside an app, the Accessibility Shortcut and the iOS 26 "Guided Access Unavailable" reports. Another topic is why it will not end.